`/v1/sessions`, together with `/v1/environments` and `/v1/agents`, makes up the set of endpoints to which the data handling status of Claude Managed Agents self-hosted sandboxes applies. Self-hosted sandboxes are the beta feature that runs an agent's tools on your infrastructure. The status has two parts. HIPAA: not eligible. Zero data retention (ZDR): not eligible, except for self-hosted Managed Agents under Legacy ZDR.